If one workspace uses none of its input tokens, the other workspaces in a Claude API organization have the whole organization limit, say 2,000,000 input tokens per minute for a model, even though that idle workspace is allowed 1,500,000. Their share falls to 1,000,000 when it consumes 1,000,000, and to 500,000 when it consumes its full 1,500,000. This is how a workspace rate limit behaves: it caps the workspace's usage and sets no capacity aside for it.